**Evaluations come first when authoring an Agent Skill**

An evaluation for an Agent Skill is a test scenario that checks whether Claude handles a task correctly with the Skill loaded. A Skill is a set of instructions in a `SKILL.md` file, plus optional extra files, that Claude reads when relevant. Anthropic advises authors to create evaluations before writing extensive documentation. Building the tests first ties the Skill to real problems. Without them, an author risks documenting imagined problems or anticipating requirements that might never materialize.